**Q: I'm an advisor, and what worries me most is the family that never complains but slowly drifts away. Does the Zocks plugin for Claude have anything that spots that?**

It does. The skill is called `client-attrition-risk`, and it is one of seven in the Zocks Advisor Intelligence plugin on the Claude marketplace. According to the plugin's listing, it finds the clients an advisor is quietly losing from their own book. It looks for households that have gone silent past their usual rhythm, then ranks them using factors such as how they felt last time. The result is an attrition-risk ranking of those households. Like the other skills in the plugin, it needs the Zocks MCP connection and refuses to run without it.